**"Our bucket, so we keep it as long as we like", right?**

*I've been telling my team that because the bucket is in our account, the encrypted EFS data from Claude Platform is a long-term archive. Someone pushed back. Who's correct?*

Your teammate is. On Claude Platform, Enterprise Frontier Safeguards (EFS, in beta) keeps Sealed Safety Data in your bucket for a retention period of up to 28 days after you send the request. Owning the storage doesn't make that data an archive. It wouldn't serve as one anyway: Sealed Safety Data consists of prompts, responses, and model reasoning encrypted in Anthropic's format, and your team can't read it, even in storage you own. It exists for automated safety monitoring. The readable copies of prompts and responses are a separate category called Transcripts.